A research assistant has a long Word draft and only wants Claude to read what it says, including the edits her supervisor marked. The docx skill, shown as an example in Anthropic's guide "How to create Skills," tells Claude to handle simple reading by converting the .docx file to markdown with pandoc. The skill's reason is that pandoc preserves document structure well and can show tracked changes. The command is:

```bash
pandoc --track-changes=all path-to-file.docx -o output.md
```

The `--track-changes` option takes `accept`, `reject` or `all`, and the skill's example uses `all` to convert with tracked changes. This route covers text contents only. If she later needs comments, complex formatting, embedded media or metadata, the skill calls for raw XML access instead.